**Troubleshooting: a sandboxed command in Claude Code can't read its credentials**

**Symptom.** With Bash sandboxing on, a shell command that Claude runs cannot read a credential file in your home folder, such as one under `~/.aws`.

**Likely cause.** From Claude Code v2.1.341, the sandbox hides a default set of credential locations from sandboxed commands on macOS, Linux, and WSL2, including on self-hosted runners. (Some Claude Desktop sessions leave them readable.) Compare the path with the set:

- Cloud providers: `~/.aws`, `~/.config/gcloud` (Google Cloud), `~/.azure`
- Identity and secrets: `~/.okta`, `~/.vault-token`
- Terraform: `~/.terraform.d/credentials.tfrc.json`, `~/.terraformrc`
- Keys: `~/.gnupg`, and `~/.ssh` apart from `known_hosts`, `allowed_signers`, and up to 100 `*.pub` files
- Claude Code's own sign-in token files

**Fix for one location.** Add the location's exact path to `sandbox.filesystem.allowRead` in your user settings. The other locations stay hidden.

**Fix for all locations.** In the same file, set `sandbox.credentials.preset` to `"none"`. This switches off the entire list.

**If your organization controls the setting.** Where `allowRead` is restricted to managed settings, ask your administrator to make the change.

**Why Claude may read the same file another way.** Hiding applies to sandboxed commands and nothing else. Claude's Read tool, an unsandboxed retry, and anything else that runs outside the sandbox can still open these locations. A repository you trust can reach them through its hooks and MCP servers. If you want the Read tool kept out of a location, add a permission deny rule:

```
Read(~/.aws/**)
```